How thinking is displayed is something a Claude API developer has options for. Picking among them means checking the beta headers involved and the way they behave when a response is streamed. These are the thinking display options. Claude Platform covers them at `https://platform.claude.com/docs/en/build-with-claude/thinking.md`, which also says which models write progress updates and explains the relationship between thinking and the effort parameter.